# Organization analytics in the Anthropic TypeScript SDK

The Anthropic TypeScript SDK exposes organization analytics as a beta resource at `client.beta.organization.analytics`, where `client` is an SDK client instance. The resource is regular in shape. Every sub-resource beneath it offers exactly one method, `list({ ...params })`. That method issues a GET request to a path beginning with `/v1/organizations/analytics/`, and it returns a page-cursor type, meaning a type whose name ends in `PageCursor`.

**Summaries and users.** `analytics.summaries.list` requests `/v1/organizations/analytics/summaries`, and its result type is `BetaAnalyticsSingleDayActivitySummariesPageCursor`. `analytics.users.list` requests `/v1/organizations/analytics/users` and yields `BetaAnalyticsUserActivitiesPageCursor`.

**Projects.** Two separate methods carry the word "projects", and they differ in both path and return type. The one nested under `apps.chat` is `analytics.apps.chat.projects.list`, which requests `/v1/organizations/analytics/apps/chat/projects` and yields `BetaAnalyticsProjectActivitiesPageCursor`. The one directly under `analytics` is `analytics.projects.list`, which requests `/v1/organizations/analytics/projects` and yields `BetaAnalyticsSessionProjectActivitiesPageCursor`. The word `Session` appears only in the type returned by the shorter path.

**Skills and artifacts.** `analytics.skills.list` maps to `/v1/organizations/analytics/skills` with the result `BetaAnalyticsSkillActivitiesPageCursor`. `analytics.artifacts.list` maps to `/v1/organizations/analytics/artifacts` with the result `BetaAnalyticsArtifactActivitiesPageCursor`.

In the calls below, `params` stands for the parameter object that each request takes:

```ts
const analytics = client.beta.organization.analytics;

const summaries = await analytics.summaries.list({ ...params });
const users = await analytics.users.list({ ...params });
const chatProjects = await analytics.apps.chat.projects.list({ ...params });
const projects = await analytics.projects.list({ ...params });
const skills = await analytics.skills.list({ ...params });
const artifacts = await analytics.artifacts.list({ ...params });
```